# Troubleshooting dreams in the Claude API

These entries cover dreams, the asynchronous jobs started by `POST /v1/dreams` that read a memory store and past sessions and write a reorganized memory store. The endpoint is in beta (`anthropic-beta: dreaming-2026-04-21`), and the Dreams API is in research preview.

**The create request returns 403.** With `output_behavior` of type `update_existing`, the dream writes into the input memory store, and the credential must be allowed to write memory stores. Use a credential that has that permission.

**The create request returns 409.** Another `update_existing` dream on the same memory store hasn't fully stopped. Retry once it has. When retrying, keep the `memory_store_id` in `output_behavior` identical to the one in `inputs`, as required.

**`outputs` is empty.** That is the expected state right after creation, when `status` is `pending`, and for a short time after the dream starts `running`. It can also stay empty for good if the dream fails or is canceled before recording its output store.

**The output store looks incomplete.** An ID in `outputs` doesn't mean the work is done. The complete result is there only when `status` is `completed`, so keep polling.

**`status` is `failed`.** Read `error`: its `type` is a code such as `timeout` or `internal_error`, and its `message` explains the failure in readable text. Polling further won't help, because `failed`, like `completed` and `canceled`, is final. For any other status, `error` is `null`.

**You can't tell what the dream is doing.** Stream the events of the session named in `session_id` (`sesn_...`) to follow its reads and writes. A `null` value means that session hasn't started.